An investor-relations team has an application that answers questions about a lengthy financial report. A colleague types, "What risk factors does this company have?" and the developer wants Claude to see the passage about risks without wading through the balance sheet and market data.

Retrieval Augmented Generation (RAG) does this. The report has already been split into chunks, meaning smaller pieces such as Strategy Outlook, Risk Factors and Balance Sheet. The system recognizes that the question concerns company risks, retrieves the "Risk Factors" chunk, and builds a prompt that holds the question and the retrieved text:

```
<user_question>
What risk factors does this company have?
</user_question>

<financial_document>
...text of the Risk Factors chunk...
</financial_document>
```

Claude receives focused, relevant context in place of the entire document.